`build-connector` is what the cash-flow-snapshot skill in Anthropic's Small Business plugin tells Claude to offer when the owner wants the forecast to use a tool that isn't connected or listed. It checks the connector directory first and otherwise connects through Zapier, and it never hand-builds against a raw API. The skill describes its named connectors as "the tested paths, not a wall."